# Briefing: interviewing rules in the law-student setup skill

**Subject.** The law-student plugin in Anthropic's claude-for-legal GitHub repository includes `cold-start-interview`, a skill that interviews a student and writes a practice profile, the configuration that other commands read. The skill sets these rules for how Claude asks and listens.

**Ask for the document first.** Claude is to assume that an answer probably exists in writing already and to prompt for a link or a paste before asking the user to type from memory. For anything longer than a sentence, the default ask is "Paste a link or a doc, or give me the short version". The skill's view: "An interviewer who makes people re-type what they've already written has failed the first job of an interviewer."

**Keep turns small.** The cap is 2-3 answerable prompts per turn, and subparts count. A single question with 5 subparts is 5 questions. The test is whether the user can answer without scrolling. Structured tap-through questions are preferred where possible because they need neither scrolling nor typing.

**Wait for the answer.** Questions that require typing come with the line "This one needs a typed answer — I'll wait," and the next question is held until the student replies. Uploads such as syllabi, outlines, graded essays, old exams and MBE sets can arrive as pasted contents or a file path. A student who says "skip for now" gets the gap flagged in the practice profile to fill later.

**Use only what the student gives.** The profile is built fresh from the student's answers. The skill says setup reads no personal Claude history, no other conversations and not the home-directory CLAUDE.md. Relevant details from earlier in the same conversation, such as a class or bar date, require asking first, and configuration entries must be typed or approved by the student.